An identity provider that hands tokens to the back end, plus a registration of the product with Anthropic in the form of an OAuth app: with these two in place, the developer's side is covered for having customers' Claude organizations pay for usage in the product. The feature that needs them is Linked billing, offered under Claude Platform OAuth. Since that service is prerelease, its endpoints and parameters can change during the beta.